**Q: With programmatic access on an MCP tunnel, what exactly gets sent to Anthropic? Does the CA's private key travel too?**

Of the certificate material, only the CA's public certificate is registered with Anthropic. Your tunnel stack generates the CA and the server certificate locally, and the private key never leaves your environment. The stack also fetches the tunnel token through the Tunnels API, authenticating with Workload Identity Federation.

Two duties remain with you. Securing the private keys is your responsibility, and so is renewing the server certificate before it expires, so track its expiry date. This describes MCP tunnels on Claude Platform, which are in research preview.